**Self-test: lists and chat abstractions in the Anthropic C# SDK**

In every exercise, `client` is an `AnthropicClient`.

**1. You want every message batch and do not care where pages begin. What do you call?**

Call `Paginate` on the first page. It returns an `IAsyncEnumerable` and requests further pages as the loop needs them. Here `parameters` holds the parameters of the list request.

```csharp
var page = await client.Messages.Batches.List(parameters);
await foreach (var item in page.Paginate())
{
    Console.WriteLine(item);
}
```

**2. A screen shows one page of batches and has a "more" button. Which members does it use?**

`Items` is the property with the current page's results. The method `HasNext()` reports whether another page exists, and `await page.Next()` fetches it.

```csharp
var page = await client.Messages.Batches.List();
// Display page.Items. When the button is pressed:
if (page.HasNext())
{
    page = await page.Next();
}
```

**3. A third-party library accepts only an `IChatClient`. Must you write an adapter for Claude?**

No. The SDK supplies an implementation of that interface, which is defined in the `Microsoft.Extensions.AI.Abstractions` library. Both `AnthropicClient` and `Anthropic.Services.IBetaService` can be used with libraries that integrate with those abstractions.

**4. Write the conversion for `claude-opus-5-6`, with function invocation, and send a prompt.**

```csharp
using Microsoft.Extensions.AI;

IChatClient chatClient = client.AsIChatClient("claude-opus-5-6")
    .AsBuilder()
    .UseFunctionInvocation()
    .Build();

ChatOptions options = new();
Console.WriteLine(await chatClient.GetResponseAsync("Name three sorting algorithms", options));
```

The model ID is the argument to `AsIChatClient`, while the prompt and the `ChatOptions` object go to `GetResponseAsync`.